# Annotated change log: four settings in a Claude Opus 5.5 triage service

A Python ticket-triage service calls the Messages API on the Claude API. Its move to Claude Fable 5.2 began with one line:

```python
model = "claude-opus-5-5"  # Before
model = "claude-fable-5-2"  # After
```

Four other settings needed a decision.

**`effort`: added.** The service never set this parameter, which controls how deeply the model thinks. Claude Opus 5.5 defaults to `medium` and Claude Fable 5.2 to `high`, so every request would have climbed one level without an error. The value is now explicit. The team repeated its effort sweep on its own evals, took new cost and latency baselines, and reviewed the system prompts, skills and other instructions it carried over.

**Advisor `model`: changed.** The service uses the advisor tool, which is in beta, with Claude Opus 5.5 as advisor. A Claude Fable 5.2 executor answers that pairing with a 400 error, as it does for Claude Fable 5.1. Only `claude-fable-5-2` and `claude-mythos-5-2` are accepted, and the team chose the first.

**`speed: "fast"`: kept.** Claude Fable 5.2 supports fast mode in Messages API requests on the Claude API, so the setting stays, and cost was re-baselined against fast mode prices. It would have to go on any platform or hosting option where fast mode isn't listed for the model, and in Claude Managed Agents. The `fast-mode-2026-02-01` beta header isn't needed. Claude API requests that still send it keep working.

**`fallbacks`: pruned.** This beta parameter, which needs the `server-side-fallback-2026-07-01` header, re-runs declined requests on another model. The explicit list now names only Claude Fable 5.2's permitted fallback targets. The refusal handler was widened to cover every `stop_details.category`, including categories never seen from Claude Opus 5.5.